# Decision Guide: Which Part of the Microsoft Docs Plugin Fits the Task?

Microsoft Docs is a plugin that connects Claude to Microsoft's official documentation. The questions below match common needs to the plugin's tools and skills.

**Do you have a general question about a Microsoft technology?**
Ask Claude to look the topic up. The plugin's marketplace listing says that Claude will search the official docs automatically. One of the plugin's three core tools is semantic search, a search by meaning, across Microsoft's documentation library.

**Is the question about a concept, a tutorial, configuration or best practices?**
Those four areas belong to the `microsoft-docs` skill, which guides documentation lookups for them.

**Do you need a complete tutorial or a detailed API reference?**
Ask Claude to fetch the full documentation page. Full-page fetching is another of the core tools, and it converts the docs to markdown, a plain-text format.

**Are you after example code in one particular language?**
The remaining core tool is a dedicated code sample search, and it offers language filtering.

**Do you want a custom body of knowledge for one specific Microsoft technology?**
The `microsoft-skill-creator` skill helps you build it. The result is a custom hybrid knowledge package, in which local reference content is combined with dynamic documentation lookups. This choice suits a user who wants to assemble a package around a technology, while `microsoft-docs` suits a user who wants guidance in finding documentation.